"Tool not found" shows up now and then in the logs of a bike-share operator's maintenance assistant. Its written procedure tells Claude to "use create_issue" whenever a docking station reports a fault, and several tool servers are connected at once.

That procedure lives in an Agent Skill, a folder whose `SKILL.md` file holds instructions that Claude reads when they become relevant, and the tools arrive through MCP (Model Context Protocol) servers. A Skill that uses MCP tools should always write their names fully qualified, as `ServerName:tool_name`. With the server prefix missing, Claude might fail to locate the tool, particularly when multiple MCP servers are available.

The repair is one edited line in `SKILL.md`:

```markdown
Use the GitHub:create_issue tool to create issues.
```

Every other MCP tool that the Skill mentions needs the same server prefix.